How far back does automatic context summarization reach in the Opus and Sonnet lines on Microsoft Foundry (hosted on Anthropic) and Claude Models on Google Cloud (Google managed)? To version 4.6 in each. Sonnet coverage runs Claude Sonnet 4.6, 5, 5.5 and 5.6, while Opus coverage runs Claude Opus 4.6, 4.7, 4.8, 5, 5.5 and 5.6. The capability is threshold compaction, a Messages API beta that triggers when input tokens reach a set threshold.